The dispatch function in a bike-share rebalancing agent begins with a block meant to catch garbled arguments from Claude. It has never fired, though the agent does sometimes stop with a `ValueError`.

The agent uses the streaming tool runner in the Claude API's Python SDK: `client.beta.messages.tool_runner(...)` with `stream=True`, a beta-namespace helper that calls the tool functions. The runner never calls a function on unparseable input. The `ValueError` surfaces while the per-turn stream is being iterated, so the handler belongs around the whole `for ... in runner` loop. Recovery means building a new runner from a history that the app mirrored while iterating.

```python
for attempt in range(3):
    runner = client.beta.messages.tool_runner(
        model="claude-opus-5-6",
        max_tokens=64000,
        tools=tools,
        messages=list(history),
        stream=True,
    )
    try:
        for stream in runner:
            mirror_turn(stream, runner, history)  # the app's own function
        break
    except ValueError:
        continue
```